`authorization`, `x-api-key`, and `x-auth-token` are examples of standard authentication header names that work for every Claude connector using a static credential, which is a fixed API key or bearer token. A remote MCP server should read the credential from such a request header, for example:

```
x-api-key: <key>
```

A different, non-standard header name needs Anthropic's approval, so a developer should ask `mcp-review@anthropic.com` first.